**Budgeting with a commitment and credits**

A procurement analyst is planning next year's software spending. His company has already committed to spend with Anthropic and holds some credits, and he wants to know what these will cover if engineers start using Warp, the cloud software factory platform on the Claude Marketplace.

The answer lies in Warp's linked billing, which is in beta. An organization that Anthropic bills directly for the Claude Platform can link itself in Warp, and Anthropic then bills it for Claude usage in Warp. That usage can be paid with an existing Anthropic commitment, or the company can pay as you go.

Two limits affect his plan. Some credits can't be used, so he should not assume that the company's credits apply. Any subscription that Warp charges is billed separately, so it belongs on a budget line apart from the Claude usage that Anthropic bills.